**`case_closed` after a teammate already answered**

*My API response to a Safety Case got a 400 with `case_closed`. It turns out a teammate had submitted a response as a file that morning. Shouldn't the API call override it?*

No. Anthropic counts the first response to a Safety Case, whether it arrives through the API or as a file, and that response closes the case. After that, the beta Safety Cases API behaves in one of two ways:

- The same response again returns 200 and changes nothing, which makes retries safe.
- Any other valid response returns a 400 error with `error.details.error_code` set to `case_closed`.

Your request differed from your teammate's, so the first one stands and can't be changed.